A mobile developer named Priya is adding embedded video meetings to a cross-platform phone app. She has been using the partner-built Zoom plugin for Claude, found in Anthropic's knowledge-work-plugins GitHub repository, and she wants to know which release of Zoom's library its guidance was drawn from before she relies on it.

The plugin's React Native Meeting SDK skill answers this in its `references/official-sources.md` file. The skill was based on a local archive analysis of version 6.7.2 of the Zoom Meeting SDK React Native package. Its other primary sources include Zoom's React Native Meeting SDK docs at https://developers.zoom.us/docs/meeting-sdk/react-native/ and Zoom's React Native modules reference at https://marketplacefront.zoom.us/sdk/meeting/reactnative/modules.html, plus crawled snapshots of both.

Priya can compare her installed package version with 6.7.2 and open those two pages to check any detail directly.